**Q: In the Python Agent SDK, is there any signal that the user changed Claude's plan before accepting it? And in a team setup, how do I know a plan is waiting on the lead?**

Both signals are in the output of `ExitPlanMode`, the tool that presents a plan for approval. `planWasEdited` shows up with the value True when the user edited the plan before approving it. `awaitingLeaderApproval` shows up with the value True when a teammate sent the plan to the team lead for approval, and the optional `requestId` holds the ID of that approval request. These fields may not be there, so check for them before reading:

```python
"planWasEdited": bool | None,
"awaitingLeaderApproval": bool | None,
"requestId": str | None,
```